An employee who is blocked from viewing something in Google Drive or Intuit QuickBooks gains no view of it by going through Claude, because the permissions already set in that software still hold. A second commitment from Anthropic concerns training: on Team and Enterprise plans, the default is that the company does not train on a business's data. Both points are among the controls Anthropic lists for Claude for Small Business, and the company directs readers to its Trust Center for the full details.